**Fields needed to define a Desktop SSH connection**

Defining an SSH connection for Claude Desktop in user or managed settings takes three required fields: an `id`, a `name`, and an `sshHost`. Two more fields, `sshPort` and `sshIdentityFile`, are optional. A minimal entry for the host `dev.example.com` looks like this:

```json
{
  "sshConfigs": [
    { "id": "dev-vm", "name": "Dev VM", "sshHost": "dev.example.com" }
  ]
}
```

Every connection is one object in an array that has no value until you set it. That array is the `sshConfigs` setting.